**What `block` limits in Claude Desktop's built-in browser**

Ravi restricts which sites Claude may open in Claude Desktop's built-in browser. He had begun listing every image and stylesheet domain that his company's allowed sites depend on, and he wondered whether the policy needed that.

The key is `builtinBrowserDefaultDomainPolicy`. In Claude Desktop v20.3155.1 (2026-12-24), its `block` value was changed to limit which sites Claude opens and which frames a page loads. It stopped limiting a page's images, styles and scripts. Under that release, Ravi's attention belongs on sites and frames.

A later release matters if he also keeps a host allowlist. In v20.12914.0 (2026-12-31), under `block`, sites in `builtinBrowserAllowedDomains` began to open even if `allowedEgressHosts` leaves them out. Where `allowedEgressHosts` lists hosts, their pages load pictures, files, and frames only from allowed addresses.